**Decision guide: should this Managed Agents session use async tools?**

Async tools let an agent in Claude Managed Agents keep working and answering messages while its tool calls run. For a new session or a new deployment, start from "on" and check whether one of the cases below rules it out.

**Must everything stop while a person decides?** Leave async tools off. In a session that has them, a pending approval holds only the call that it belongs to, and the agent carries on with other work. Without them, the agent does nothing else until its calls have results.

**Where does the agent run?** Keep the feature off on Amazon Bedrock and on a self-hosted Claude Managed Agents server. A self-hosted sandbox is a different thing from a self-hosted server, so don't treat the two as one case.

**Does the model support the feature?** If it doesn't, leave the `async_tools` field out.

**Does the client already exist?** Async tools alter how a client has to answer tool calls. Code written before the feature should stay on sessions without it until that code has been updated.

**Is the tooling current?** Only the latest SDK or `ant` CLI version should be used, since an older release has no `async_tools` field. When `EnvironmentWorker` or the session tool runner is what serves the calls, upgrade that first.

**Is extra cost acceptable?** The feature can add both runtime and token cost.

If none of these rules the feature out, create the session with `async_tools` set to `{"type": "enabled"}`.